Aiko set `model` in her project's settings file, but Claude Code kept starting on a different model. She eventually found an old line in her shell profile exporting `ANTHROPIC_MODEL`, and wondered where shell variables rank among the settings files.

They have no rank. Environment variables aren't a level in Claude Code's settings precedence stack. Where a behavior has both a shell variable and a settings key, the winner is decided for each pair separately. Two variables paired with `model` work in opposite ways:

- `ANTHROPIC_MODEL`, exported in the shell, applies over the `model` key from any file.
- `ANTHROPIC_DEFAULT_MODEL` applies only when no file sets `model`.

If Aiko wants a shell-level fallback that yields to her files, she removes the `ANTHROPIC_MODEL` export and uses `ANTHROPIC_DEFAULT_MODEL` instead. Other pairs have to be checked individually.